**Q: A dynamic workflow run in Claude Managed Agents reported everything as "confirmed", and I don't believe it. What usually goes wrong in these?**

A dynamic workflow is the multi-phase plan that the agent writes for a run in Managed Agents (beta). Three flaws are worth checking in it:

- **Loose definitions:** read how the prompts that the workflow writes for its agents define words like "passed" or "confirmed". Start here, given your symptom.
- **Empty lists:** look for a phase that depends on a list that can be empty.
- **Dropped values:** look for values that one phase returns and no later phase uses or checks.

The API doesn't return the workflow, so ask the agent to print it. That is a paid turn, and the printout is the agent's own copy, not a record.